**Two of our models have very different traffic, but the Claude Platform on AWS limit increase form has one Input box and one Output box. Add them together?**

Don't sum them. In the **Request higher limits** form, the **Peak tokens per minute** numbers apply to each model you selected. When one model needs different figures, write them in the next field, **What are you building, and why do you need higher limits?**

Two more points affect what you type. The boxes take peak per-minute values, not daily totals. And **Input** should leave out tokens read from the cache, because for most models those tokens don't count toward input-token limits.